A name clash can block a version change for a Plugin in a Claude Enterprise organization's library marketplace. The clash arises when the requested version, which differs from the served one, would add a skill named the same as an organization skill, specifically one that the Plugins API does not list. Reading `details.skill_name` in the error shows which name collided. The Update Plugin endpoint, `POST /v1/organizations/plugins/{plugin_id}`, reports this as HTTP 409 with the `error_code` `skill_name_taken`.